# Troubleshooting credentials and regions in the Claude Platform on AWS SDK client

These entries cover the beta SDK client for Claude Platform on AWS, using the Python names (`AnthropicAWS` and its arguments). SigV4 is AWS request signing.

**The client sends a bearer token although SigV4 was intended.** Check whether `ANTHROPIC_AWS_API_KEY` is set. The client picks credentials in this order:

1. `api_key`, sent as `Authorization: Bearer`
2. `aws_access_key` with `aws_secret_key`, using SigV4
3. `aws_profile`, using SigV4 with that named profile
4. the `ANTHROPIC_AWS_API_KEY` environment variable, sent as `Authorization: Bearer`
5. the default AWS credential provider chain, using SigV4

A leftover variable at step 4 wins over the default chain. Unset it, or pass `aws_profile` or explicit keys, which rank higher.

**The client fails because it has no region.** No default region exists, and the client needs one to sign with SigV4 and to construct the base URL. Pass `aws_region` or export `AWS_REGION`. All SDKs other than Java also fall back to `AWS_DEFAULT_REGION`, and TypeScript and Rust then look in the AWS config file. The exception is an API key combined with a base URL in `ANTHROPIC_AWS_BASE_URL`, which needs no region.

**A short-term API key worked earlier and no longer does.** A short-term key is a time-limited token generated from AWS credentials, so it may have expired. The SDK does not renew it. Generate a fresh token and construct a new client.